An analyst at a consulting firm built her own slide-outline plugin, and colleagues keep asking the help desk about it. The developer who maintains the help desk's lookup tool wants it to show which people she passed the plugin to, and he wonders whether he can add a button to change that list.

For Claude Enterprise organizations, the Plugins API has a shares resource with a single endpoint:

```
GET /v1/organizations/plugins/{plugin_id}/shares
```

It returns who a member has shared their own plugin with. The resource is read-only, with no `POST` or `DELETE` counterpart, so his tool can display the list but cannot edit it through shares. The call needs an Enterprise Admin API key, and as a `GET` endpoint it accepts the `read:plugins` scope.